Some of the receipts uploaded to an expense-tracking app reach the Claude API as unreadable garble. For those, Claude writes a polite paragraph about why it cannot pull out a total, and the app discards the paragraph after paying for it.

A stop sequence, a string registered on the request that ends generation when the model emits it, can act as a content-aware early exit. The developer picks a sentinel such as `<CANNOT_REVIEW>`, registers it as a stop sequence, and tells the model when to emit it:

```
If the receipt cannot be read, output <CANNOT_REVIEW> immediately.
```

The model then stops instead of spending output tokens on an explanation. This differs from `max_tokens`, a cap that the model never sees and that cuts a response off mid-thought whatever its content.